Reading a page as text rather than as a picture still uses tokens. When page text, an accessibility tree, or console or network entries are returned to Claude as tool results, they add to consumption, just as screenshots and zoom images do when billed as image input. Pairing the agent with your own tools, or with computer use, bash or the text editor, adds those tools' separate token costs. This is how costs accumulate with the browser use tool, which follows standard tool use pricing.